**I want a scheduled task in Claude Cowork that sends my weekly status update automatically. Any reason not to let it send from day one?**

Yes: scheduled tasks in Claude Cowork run while you aren't watching, and on day one you don't yet know whether this one behaves as you need. Start by prompting it to draft the update for your review rather than send it on your behalf. Wording such as "Don't message anyone — draft only" makes that limit explicit.

Read the drafts it produces and send them yourself. Keep the task in this draft-only arrangement until you're confident that it runs the way you need it to.